Factual Findings is the memo section where the internal-investigation skill, part of the employment-legal plugin in Anthropic's claude-for-legal repository, sets out what the evidence shows. It is organized by issue, with one section per allegation, and it is arranged neither by witness nor purely chronologically. Claude is told to cite investigation log entry IDs inline in brackets, to quote documentary evidence where it is significant, and to present conflicting accounts directly without smoothing them over.